**`SIGTERM` and Claude Code self-hosted runners**

`SIGTERM` is enough on its own to shut down a runner, the process that executes sessions in a Claude Code self-hosted environment. A kill that delivers it doesn't require `--retire-at`, the flag meant for hosts destroyed at a known time with no signal or with a grace period too short to drain. On receiving `SIGTERM`, the runner drains. If you set `--defer-shutdown-max-min`, it keeps serving the sessions it already holds. Self-hosted environments are in public beta on Team and Enterprise plans.